One minute, one page, or five minutes with three slides: a scientist describing a planned project can be ready for each of these lengths. The shortest is an elevator pitch, the written one is a single-page summary, and the longest spoken one is a 3-slide presentation. All three formats are laid out in the Bio-Research plugin's scientific-problem-selection skill, under Phase 3 of Skill 8, Integration and Synthesis.